The team behind a brewery's inventory assistant wants its build pipeline to run under a machine identity rather than a person's secret. Their provisioning script creates workspaces without trouble, then gets turned away when it tries to add the non-human account.

In the Admin API, service accounts, federation issuers and federation rules (the latter two belong to workload identity federation) are OAuth-only. These endpoints reject API keys, the `sk-ant-admin` kind included, and require an OAuth token with the `org:admin` scope. Requests that create, change or delete a telemetry destination have the same requirement.

A developer can get the token by logging in with the `ant` CLI under a dedicated profile. `ANTHROPIC_API_KEY` must be unset, because the key wins when both variables are set.

```bash
ant auth login --profile admin --scope "org:admin" --base-url https://api.anthropic.com
ant profile set base_url https://api.anthropic.com --profile admin
unset ANTHROPIC_BASE_URL ANTHROPIC_API_KEY
export ANTHROPIC_AUTH_TOKEN=$(ant auth print-credentials --profile admin --access-token)
```